"Where do I say what kind of machine the agent gets?" asks a developer at a surveying firm, whose agent converts field measurements with Python packages from a public registry. He has been searching the message payload for such a setting.

In Claude Managed Agents (beta), that setting lives in the environment, the configuration for where sessions run. The sandbox is provisioned when a user event is sent to the session, and the environment that the session references decides how it is built. With the Python SDK, given an existing `agent`:

```python
from anthropic import Anthropic

client = Anthropic()

environment = client.beta.environments.create(
    name="survey-env",
    config={
        "type": "cloud",
        "networking": {"type": "limited", "allow_package_managers": True},
    },
)

session = client.beta.sessions.create(
    agent=agent.id,
    environment_id=environment.id,
    title="Convert measurements",
)
```

Code in this sandbox can reach public package registries and code hosts. Because no `allowed_hosts` are listed, web search and web fetch would return nothing.